`BUILD_PLAN_TEMPLATE.md`, in the archived repository anthropics/riv2025-long-horizon-coding-agent-demo, is written as an XML-style document whose root element is `<project_specification>`. Its elements include the following, shown here empty and without the template's guidance comments:

```xml
<project_specification>
  <project_name></project_name>
  <overview></overview>
  <technology_stack>
    <frontend_application></frontend_application>
    <data_layer></data_layer>
    <build_output></build_output>
  </technology_stack>
  <infrastructure>
    <cdk_stack></cdk_stack>
    <cdk_testing></cdk_testing>
    <database_design></database_design>
  </infrastructure>
  <api_contract></api_contract>
  <core_data_entities></core_data_entities>
  <pages_and_interfaces></pages_and_interfaces>
  <core_functionality></core_functionality>
  <aesthetic_guidelines></aesthetic_guidelines>
  <final_integration_test></final_integration_test>
</project_specification>
```

Two of these elements, `technology_stack` and `infrastructure`, hold three nested elements each. The author of a new project's build plan fills in each one.